**Support ticket: "File uploads show up, but sign-ins never do"**

*Customer:* Our query to the Compliance API Activity Feed passes `organization_ids[]` for one of our organizations. File and chat events arrive, but we see no sign-ins or sign-outs. Should we wait longer?

*Reply:* Waiting will not change the result. Activity Feed entries become queryable within 1 minute of occurring. The exceptions are some `ccr_session_deleted` activities, which take longer, and Security posture activities, which can also take longer.

The cause is the filter. When a request includes `organization_ids[]`, the feed leaves out activities that belong to an account. To read one organization's sign-ins and sign-outs, call the feed with a key that is restricted to that organization.

Check the credential that you switch to. The feed accepts Compliance Access Keys, recognizable by the `sk-ant-api01-` prefix, and Admin API keys, recognizable by `sk-ant-admin01-`. Whichever type you use has to carry the `read:compliance_activities` scope.

Three other filters are available for narrowing the results:

- `actor_ids[]` selects who performed the activity.
- `activity_types[]` selects the kind of event, from hundreds of distinct types.
- `created_at.gte`, `created_at.gt`, `created_at.lte`, and `created_at.lt` set a time window.

The parameters that end in brackets are repeatable. Send the parameter once for each value, so two actors means two `actor_ids[]=...` pairs in the query string.